After a small configuration change, Daniel's agent stopped running the shell scripts that his team had set up to fire around tool calls. The scripts are still listed in a settings file and nobody edited them. The only difference is that Daniel now tells the Claude Agent SDK explicitly where settings should come from.

Those scripts are shell command hooks, meaning hooks defined in settings files. They are separate from the callback functions registered in code. With default `query()` options, the Claude Agent SDK loads shell command hooks from settings files as well. Once Daniel sets `settingSources` in TypeScript, or `setting_sources` in Python, the hooks are kept only if his list includes the source that contains them. His fix is to find which settings file defines the hooks and add the source containing them to that option.